Sixteen Claude models, drawn from the Fable, Opus, Sonnet and Haiku families, are available on two platforms to a company that wants its eligible customers' safety data in a bucket held by itself or the customer. A model supported on one of the two is also supported on the other, because their lists are identical. The platforms are the Claude API and Claude Models on Google Cloud (Anthropic managed), and the feature is Enterprise Frontier Safeguards (EFS) for customer traffic, a Messages API beta.